**Q: I assumed Anthropic's launch-your-agent skill was a timed workshop for automating some recurring chore. My idea is a one-time job, so is it the wrong tool?**

It fits, because that assumption is mistaken. The CLAUDE.md of the anthropics/launch-your-agent repository describes the Claude Code skill as general-purpose and not a workshop. It has no clock or "hour" framing, and there is no "recurring task" requirement, so a one-off agent on Claude Managed Agents is in scope.

Iteration is what organizes the skill. You scope a v0, the first version of the agent, then launch it and grade it. Upgrades are layered on as v1 and v2 through NEXT-DIRECTIONS, the file where the skill records planned later versions.